# Self-test: moving an EFS workspace off its bucket in the Claude Console

Enterprise Frontier Safeguards (EFS) is in beta, and its customer-owned storage keeps Sealed Safety Data in a bucket in your cloud account. Answer each question before you read the solution.

**1. A workspace has two open Safety Cases. Can you switch its storage now?**

Not yet. Respond to both cases and wait until they close. If the bucket is changed or removed first, Anthropic might not read your response file.

**2. Which page holds the setting, and what are the options?**

Each workspace has a **Data retention** page. There you can pick another bucket under **Sealed Safety Data storage**, pick the **Anthropic managed** card, or pick the **Legacy ZDR** card (Legacy Zero Data Retention) if it is listed. Talk to your Anthropic account team before you choose another bucket.

**3. You made your choice. What do you check before saving?**

Look at **Safety Case and Transcript storage**. If it still shows the old bucket, change it as well, and then save.

**4. The Anthropic managed card can't be selected. What comes first?**

Change your organization's policy for new workspaces, then return to the card.

**5. What does selecting Anthropic managed change besides storage?**

The workspace leaves EFS, and Anthropic Human Review can be turned back on.

**6. A workspace on Claude Models on Google Cloud (Anthropic managed) was moved to Legacy ZDR. How does the team use EFS again?**

That card also took the workspace off EFS. On this platform, the team creates a new workspace on the **Enterprise Frontier Safeguards** card.